**Q: Does the hillclimb renderer read my run directory itself? I moved some result files around and want to know which component I have to change.**

The renderer doesn't touch your run directory. Under the hillclimb state schema (v2), the work is split in two. An adapter reads the run directory, whatever it looks like, and the renderer produces `report.html`. The only thing passed between them is `state.json`.

So a change in how your files are laid out is an adapter matter. As long as the adapter still emits a `state.json` that follows the v2 schema, the renderer needs no change, because that file is the single handoff between the two components.